Beyond its chat and Talk tools, the Zendesk MCP Bridge plugin for Claude lists eight more tools under the prefix `C_zendesk-public-api_`, all with names that continue with `list_`. They are named for groups, macros, organizations, queues, requests, satisfaction ratings, search results and SLA policies.

```
C_zendesk-public-api_list_groups
C_zendesk-public-api_list_macros
C_zendesk-public-api_list_organizations
C_zendesk-public-api_list_queues
C_zendesk-public-api_list_requests
C_zendesk-public-api_list_satisfaction_ratings
C_zendesk-public-api_list_search_results
C_zendesk-public-api_list_slapolicies
```